Two components power a warehouse inventory-audit tool: a chat panel that calls the Claude Messages API, and a background worker built on Managed Agents. The developer wants both to survive very long histories and is deciding which opt-in flags the feature adds to each client.

The feature is threshold compaction, in beta on select models, which replaces older context with a summary. It has exactly one required beta header, `compact-2026-01-12`, and that header applies only to the Messages API. The chat panel therefore sends it together with a `compact_20260112` edit in `context_management.edits`.

The worker is a different case. On Managed Agents, compaction is always on: it compacts the session's conversation history to fit the context window, and each compaction emits an `agent.thread_context_compacted` event. The `compact-2026-01-12` requirement does not name Managed Agents.